A podcast show-notes tool wraps its Claude API call in a try block, yet an `AnthropicInvalidDataException` surfaces several lines later, in code that reads a field of the returned message. The developer wonders why `create(...)` succeeded at all.

This is the default behavior of the Anthropic Java SDK. When the API returns a response that doesn't match the expected type, the SDK raises no exception on receipt. `AnthropicInvalidDataException` is thrown only if the code directly accesses the mismatched property, so a mismatch in a property the tool never reads causes no exception.

The developer can handle the exception where properties are read, or move the check forward by calling `validate()`, which checks upfront that the response is completely well-typed:

```java
import com.anthropic.models.messages.Message;

Message message = client.messages().create(params).validate();
```

In this call, `client` is an `AnthropicClient` and `params` is a `MessageCreateParams`.